At a retail group, an engineer writes a weekly report comparing Claude settings across regional business units. He copies an organization ID straight from the list of organizations, yet the settings request fails with a 404 saying the organization is "not found in this organization's hierarchy". He has retyped the ID three times.

The ID is not the problem here. In the Claude Compliance API, `GET /v1/compliance/organizations/{organization_id}/settings` returns the same 404 `not_found_error` for an organization the key does not cover, for an invalid UUID, and for a parent organization that does not have the settings endpoint enabled. Verifying the ID against List organizations rules out the first two cases. When a known-good organization ID still returns 404, the settings endpoint is not enabled for the parent organization. The fix is to contact your Anthropic representative.